**Glossary of identifiers from Claude Code 2.1.336**

The entries below explain names that appear in version 2.1.336 of Claude Code, Anthropic's agentic coding tool. Each one applies under particular conditions.

**`/gateway-sign-in/callback`** is an address that an admin registers. Once it is registered, users in an Enterprise Admin Console organization can run `/login` to sign in to an Amazon Bedrock proxy through an identity provider. This kind of sign-in was new in 2.1.336.

**`CLAUDE_CODE_RETRY_WATCHDOG_MAX_SUBAGENT_MODEL_LIMIT_WAIT_MS`** is an environment variable for unattended retry mode. A subagent that reaches a usage limit can end up sleeping until the limit resets. With this variable, the mode can end that wait at some usage limits.

**`disableWindowsBashCommandSplit`** turns off the command split on Windows. Its context is a group of Bash fixes from version 2.1.335, covering long commands, path hints and the working folder. Version 2.1.336 brought those fixes to Team, Enterprise and API keys as well.

**`bin/`** is a plugin folder that now draws attention from the validator. A plugin with files in this folder is refused by claude.ai, so `claude plugin validate` gives a warning about it.

**`--strict`** is an option of `claude plugin validate`. From 2.1.336, it fails on a plugin that has files in its `bin/` folder:

```bash
claude plugin validate --strict
```